# Reference list: Amendments 1 to 5 from the run1-toml difference report

In Anthropic's code-migration-kit-with-claude-code repository, the run1-toml report compared Translation A (rulebook-driven) and Translation B (scratch baseline) of Python toml 0.10.2's `encoder.py` into TypeScript. Every difference was ruled "rulebook right" (A wins), "native right" (B wins), "both defensible" or "both wrong", and rulebook gaps were turned into numbered amendments. The first five arose under all four verdicts.

**Amendment 1 (rulebook right, on posture).** Python's `_dump_str('a\x01b')` returns the corrupted `"ax01b"`. A matched it with an invented `_repr`, since `%r` had no mapping, and B's `escapeString` wrote valid TOML. Because acceptance is behavioral comparison with the original, B's fix would produce diffs that look like translation errors. The report wanted it shipped as a flagged post-parity patch.

**Amendment 2 (both wrong).** No rule addressed Python's IndexError on index access versus JavaScript's silent `undefined`.

**Amendment 3 (native right).** The int/float→number row in rulebook section S2 ignored formatting, `str(float)` versus `String(number)`. A's `_dump_float(Infinity)` gave `"Infinity"`, invalid TOML, under a `TODO(port)` deferral. B's `formatFloat` produced `nan` / `inf` / `-inf`, byte-identical to Python.

**Amendment 4 (both defensible).** Python writes `5.0` where both translations wrote `5`, and only A flagged it. The report traced the loss to JavaScript's number model and said the rulebook should declare it accepted so the parity harness can normalize it.

**Amendment 5 (rulebook right).** A preserved the `dump_funcs` dispatch table as a `Map<string|Function, DumpFunc>` that subclasses can mutate. B's `switch` in `dumpValue` cost it `TomlNumpyEncoder` and loosened `TomlPreserveCommentEncoder` to a duck-typed `isCommentValue` check that misclassifies leaf objects having a `dump` function. The rulebook had been silent on type-keyed dicts, so the report said to canonize A's mapping.